**I added `cache_control: { type: "ephemeral" }` to my `client.messages.create` call in TypeScript, ran it once, and it wasn't any cheaper. Is caching broken?**

A single run can't show any savings, so what you saw is expected. With prompt caching on the Claude API, the first request is paid at full cost. The lower price only appears on subsequent requests that reuse the same context.

Keep the scope of the discount in mind too. It covers the cached portion of the prompt, such as a long document repeated in the `system` prompt, and not the request as a whole. To see the effect, send several requests that share that context and compare the later ones with the first.